An agency that writes event listings for several city guides runs a nightly Go job against the Claude API. An administrator has just handed the developer a personal API key and mentioned that it is scoped to the whole organization. The developer needs to know whether swapping in the key is the only change.

One more piece is required. When the Anthropic Go SDK is used with a personal or service account key that is scoped to the organization, the request has to carry a workspace ID. That ID goes in the `anthropic-workspace-id` request header, and the Go SDK offers a per-request option for selecting the workspace.

So the job supplies the key, either through the `ANTHROPIC_API_KEY` environment variable or `option.WithAPIKey`, and also sets `anthropic-workspace-id` on its requests. The condition covers both kinds of organization-scoped key, personal and service account.